**Exam problem with model answer: what did the policy protect?**

**Problem.** A team self-hosts sandboxes for Claude Managed Agents (beta). Its agent has `bash` and a custom tool, `rotate_dns`, that the team serves from inside the sandbox. The tool's API token sits in a file on the worker's host, and the tool's permission policy is `always_ask`. The worker writes tool outputs to a local log. During a session, the agent runs a `bash` command that prints the token file.

(a) Should the policy on `rotate_dns` have blocked the command?
(b) What should the team change?
(c) Can Anthropic remove the token from the local log?

**Model answer.**

(a) No. A permission policy settles one question: whether the model's call to that tool runs. The model never called `rotate_dns` here. It ran a shell command, and the agent's `bash` commands count as code on the worker's host. A policy doesn't keep such code from getting at a custom tool's credentials, or at the tool's code, directly.

(b) Move `rotate_dns` and its token into a process that the sandbox can't reach. This placement is the guidance for any custom tool that needs `always_ask` or `auto`. Choosing a different policy value while leaving the tool and its token within reach of the sandbox would not close the direct path.

(c) No. Tool output is session content, and session content that has reached a self-hosted worker is beyond Anthropic's data lifecycle controls. Anthropic can't enforce retention in the team's environment and has no visibility into what the worker does with delivered content. Redacting or deleting the log entry is the team's work.